When a Go program passes the Claude API a bad model ID or names a bad resource, the Go SDK returns an `*anthropic.Error` whose `StatusCode` is 404. When the program sends too many requests and should back off before retrying, the same error type arrives with `StatusCode` 429. A monthly spend cap also produces a 429, and that kind cannot be retried. Both values are read as `apierr.StatusCode` after `errors.As(err, &apierr)` succeeds.